The Adobe Workfront plugin for Claude has four approval tools that relate to documents, all named with the `approvals_` prefix:

- `approvals_find_document_version_by_name`
- `approvals_get_document_by_version_id`
- `approvals_get_documents_by_project`
- `approvals_resolve_document_scope`

Going by their names, they cover finding a document version by name, getting a document by version ID, getting the documents of a project and resolving document scope.